**Drafting and pruning `CLAUDE.md` in Claude Code**

Nobody has to write Claude Code's `CLAUDE.md` instruction file from a blank page. To get a first draft built from the codebase, run `/init`, and expect most later editing to be deletion. For proposals on what to cut because Claude can infer it from the code anyway, use `/doctor`. Stale or conflicting content is a separate problem: wording aimed at older models, references to files that are gone, and instructions that disagree with one another. The command that flags those is `/doctor prompt-audit`.